**When an MCP extension takes effect**

Support on one side of a connection is not enough to activate a Model Context Protocol (MCP) extension. If a client supports an extension but the server has not declared it, or the server declares it but the client does not, the client does not use that extension. This opt-in rule applies to every MCP extension. The declaration that both client and server must make goes in the `extensions` field of their capabilities.